**Briefing: public-sector, clinic and unusual practices in ip-legal**

Early in Part 0 of its cold-start interview, the ip-legal (IP Counsel) plugin from Anthropic's claude-for-legal repository asks a single practice-setting question. It is asked once so that the Part 4 approval matrix, which covers who approves enforcement letters, branches correctly. Three of the choices cover solo / small firms with no hierarchy, midsize / large firms, and in-house teams. The remaining two are "Government / legal aid / clinic" and "My practice doesn't fit any of these."

*Government, legal aid and clinics.* These users are asked about their supervision structure and about any restrictions on their practice. The cold-start-interview skill steers legal aid and clinic users toward a supervision model, asking who supervises and at what point a matter goes up to the supervising attorney. Government users have the questions adapted to the approval chain inside their agency or office.

*Practices outside the categories.* The skill names international arbitration, public international law, amicus-only work, academic consulting, pro bono panels, tribal court, military justice and maritime as examples that the standard categories assume away. In such cases Claude is told to invite the user to describe the practice in their own words: what they do, who for, which jurisdictions and forums, and what the work looks like. The profile is then built from that free-form description, with flags showing which template fields were filled, which were adapted, and which were left empty because they do not apply.

The skill gives its reason in one sentence: "A profile built from a forced fit is worse than a sparse profile built from what's actually true."